Dmitri maintains a Python service at an insurance brokerage. Reviewing the code, he notices that every call handling uploaded files and skills goes through a part of the client set aside for beta features, and he wonders whether those calls belong there anymore.

Anthropic's changelog points the other way. Its announcement that the Files API and the Skills API are out of beta was illustrated with a Python diff, a before-and-after view of code changes, that moves Files and Skills API calls off this prefix:

```python
client.beta
```

The illustration matches the announcement itself: both APIs are now stable, and requests to `/v1/files` and `/v1/skills` no longer need beta headers. Dmitri can search his repository for Files and Skills calls made through `client.beta` and treat those as the lines to migrate.